How many scopes must a Compliance Access Key carry to work with Claude Enterprise content in the Compliance API? One is enough if the key lists and fetches chats, files, projects and attachments without removing anything, and that one is `read:compliance_user_data`. Two are needed once the key calls a delete endpoint: the read scope stays, and a second scope joins it. That second scope, which no retrieval call requires, is `delete:compliance_user_data`.